Once a day, a customer-owned storage bucket covered by Anthropic's check either passes or fails, and that check is the sole origin of bucket events in Claude API organization webhooks (beta). You can't trigger a sample event. Provided your organization has organization webhooks turned on, a failed check is reported as `external_storage.failed`, and a later pass, once that failure event has been sent, is reported as `external_storage.recovered`.